**So if `acted_through` is missing from a `claude_chat_updated` activity, a human made the edit by hand. Right?**

That conclusion doesn't hold. In the Claude Compliance API activity feed (`GET /v1/compliance/activities`), `acted_through` identifies software known to have updated a chat on the actor's behalf. It is set to `claude_tool` when the chat was renamed through Claude's built-in tool for renaming chats, and it is omitted otherwise. Its absence does not show that a person made the update. The field is optional, and its listed values are `claude_tool`, `unspecified` and `null`. More values may be added over time, so write your parser to accept a string it hasn't seen instead of failing on it.